A developer preparing a lunchtime talk for her team wants a small, real example of moving reporting instructions out of an overgrown system prompt. One is the `weekly-report` skill, found at `agent-decomposition/.claude/skills/weekly-report/SKILL.md` in Anthropic's GitHub repository anthropics/cwc-workshops.

The file belongs to StockPilot, the material for Workshop W5 at Code with Claude 2026. In that workshop, participants inherit an inventory-management agent for an outdoor-gear retailer, with 12 tools, 3 hardcoded subagents and a 402-line system prompt, and decompose it using Skills, code execution and one subagent. The inventory data is simulated. To get the file:

```bash
git clone https://github.com/anthropics/cwc-workshops && cd cwc-workshops/agent-decomposition
```

She should tell her audience that the materials carry the notice "Workshop materials. Not maintained and not accepting contributions."